**Q: Two of our teams both want to call their agent memory store `team-runbooks` in the same workspace. I believe names can repeat, so Terraform's `anthropic_beta_memory_store` should allow that. Right?**

Yes, that's right. Memory store names don't have to be unique in a workspace, so two stores can share one. A memory store is a named container for agent memories, and in the Anthropic Terraform provider `name` is the only argument that `anthropic_beta_memory_store` requires. It is a String, it must be 1 to 255 characters long, and it can't contain control characters. The smallest valid configuration sets nothing else:

```terraform
resource "anthropic_beta_memory_store" "example_beta_memory_store" {
  name = "team-runbooks"
}
```